**Connecting a plugin listing to its server's listing**

A developer who has both a remote MCP server and a Claude plugin that references it ends up with two listings in Anthropic's directory, one MCP connector and one plugin bundle. To tie them together, the developer should submit both from a single organization. When that condition is met and the bundle references the connector, the two listings can be paired.